Back to app, an item in Claude's Organization settings menu, sits at the bottom of that menu in the new design that Anthropic announced on Dec 10, 2026. The announcement, which covered Team and Enterprise plans, described this as a move from the item's earlier position. It also stated that personal settings are in the profile menu.